**Q: I thought every tool in the Bubble MCP was for creating something new. Is there really nothing for checking an app for problems?**

There is. Many of the Bubble MCP's tool names start with `create_`, but not all of them do. The Bubble MCP is the beta connection that lets Claude build apps in a Bubble account, and its tool list in the Claude marketplace includes these four:

```
check_app_issues
check_node_issues
apply_changes
acknowledge_undo_recovery
```

Two of them, `check_app_issues` and `check_node_issues`, are named for checking issues. The other two, `apply_changes` and `acknowledge_undo_recovery`, are named for applying changes and acknowledging an undo recovery.